`StopRecording()` on `IMeetingRecordingController` ends a local recording in the Windows Meeting SDK example of the partner-built Zoom plugin. A return value of `SDKERR_SUCCESS` confirms the stop, but the app must still wait for the `onRecording2MP4Done` callback, which reports that MP4 conversion has completed, to get the final file path.

```cpp
void stopRecording() {
    if (!g_recordController) return;
    
    SDKError err = g_recordController->StopRecording();
    
    if (err == SDKERR_SUCCESS) {
        std::cout << "Recording stopped" << std::endl;
        // Wait for onRecording2MP4Done callback for final file path
    } else {
        std::cerr << "Failed to stop recording: " << err << std::endl;
    }
}
```